# Questions and Answers: Journal Entries in Claude Cowork

**Can Claude Cowork do more than compare two ledgers?**
Yes. For intercompany reconciliation at month-end close, it matches balances between the subledgers of two entities, categorizes the differences, and drafts journal entries (JEs), each with a memo and a support reference. On Claude Academy this appears as a Finance use case of roughly 10 minutes.

**What does `/journal-entry` do?**
It is a skill in the Finance plugin for Claude Cowork. Its job is preparing month-end close entries with proper debits and credits and the supporting documentation. The reconciliation can also be run from a prompt alone, so a user whose admin manages plugins and has not yet made this one available can proceed without it.

**Our team has its own conventions. Must we accept the skill as shipped?**
No. Treat a plugin skill as a starting point. You can adapt it to your own practices and expertise, or save work you have finished as a skill of your own. After completing a recon, tell Cowork:

```
Make what we've done in this task so far into a skill, or edit the /journal-entry skill with my feedback.
```

**How much effort does customizing take?**
It takes a few minutes of conversation. The skill applies your standards on every run after that.

**What ends up inside the customized skill?**
Your match logic, your FX policy, and your JE template.

**Can other controllers use my version?**
They can once you share it with them. Each entity controller then performs an identical recon, with matching buckets for the differences and a common memo format.